**Ending a Claude Code teammate's session gracefully**

To close out one member of an agent team cleanly, tell the lead session which teammate should stop, using its name, as in "Ask the researcher teammate to shut down." The outcome isn't guaranteed, because the teammate may decline and explain why instead of exiting. If it agrees, it exits gracefully. The message that the lead sends on your behalf is called a shutdown request. This applies once agent teams are turned on with `CLAUDE_CODE_EXPERIMENTAL_AGENT_TEAMS=1`; the feature is experimental, and shutdown behavior is among its areas with known limitations.